**`/connectors/{connector_id}/rbac_roles`**

`rbac_roles` is a sub-path of one connector in the Admin API's Connectors API, a Claude Enterprise beta that organizations with HIPAA readiness enabled can't use. It returns what each custom role allows on that connector (RBAC stands for role-based access control). `{connector_id}` is the connector's `id`. A Compliance Access Key with `read:compliance_org_data` can call it while the Compliance API is on.

```bash
curl --fail-with-body -sS \
  "https://api.anthropic.com/v1/organizations/connectors/$CONNECTOR_ID/rbac_roles" \
  -H "x-api-key: $ANTHROPIC_COMPLIANCE_ACCESS_KEY" \
  -H "anthropic-version: 2026-10-21" \
  -H "anthropic-beta: ce-connectors-2026-09-16"
```